# Comparing three variant blocks in the Anthropic Terraform provider's `anthropic_beta_agents` data source

The `anthropic_beta_agents` data source belongs to the Anthropic Terraform provider, a public beta that manages Claude Managed Agents resources as code. Several of its read-only settings are made of nested variants, which are named sub-blocks that stand for the possible choices. Three such settings sit under `items.tools.agent_toolset_20260401.configs`, and they differ in how many variants they have and in whether a variant holds data.

| Block | What it describes | Variants | Variants with attributes |
|---|---|---|---|
| `web_fetch.url_sources.server_tool_results` | Which of the web_search and web_fetch tools' results contribute URLs that may be fetched | `all`, `except`, `none`, `only` | `except` and `only`, each with a `tools` list |
| `web_fetch.url_sources.user_input` | Whether URLs in the text of user messages may be fetched | `all`, `none` | Neither |
| `web_search.permission_policy` | The permission policy for tool execution | `always_allow`, `always_ask`, `auto` | None of the three |

Of the three, `server_tool_results` is the largest, with four variants. It is also the only one in which a variant carries content: `except` and `only` hold a `tools` list, while its `all` and `none` variants are empty.

The `user_input` block is its sibling under `url_sources` and shares the names `all` and `none`. It stops there. No `except` or `only` variant exists for user messages, so the block offers just two choices.

A different vocabulary appears in the `permission_policy` block of `web_search`. Its three variants are `always_allow`, `always_ask` and `auto`, and like the variants of `user_input`, they have no attributes of their own.